The first-match rule for claude.ai's Security posture page settles cases where one member qualifies for several tiers of access. The tiers are checked in a fixed order: **Owner**, **Primary owner**, or a custom role with **Owner access**, then **Can manage**, then **Can view**. Whichever fits first is the one that applies. For a member with the **Custom** role type who has both **Owner access** and **Can view**, the top tier wins, so that member can see the page, attest, clear attestations, and turn the page off and on.